**Finding where a GitLab, Bitbucket, or Azure DevOps token is stored**

Storage depends on how the credential reached Claude Code. Pasting a token into a sign-in dialog puts it in the macOS Keychain or alongside your Claude login. A token or password that git already manages stays with git's credential helper, and one helper, `store`, leaves it on disk without encryption. Both cases concern the sign-ins that Claude Code uses on these three hosts when you run `/ship` or `/steward` on a pull request.